**Review comments on a draft onboarding note for investment bankers using Cowork**

A team lead drafted this note about Anthropic's financial services plugins for Cowork, a mode of the Claude Desktop app:

```
1. In Cowork, go to Browse plugins and add the GitHub repo.
2. Install the investment banking plugin.
3. Commands: /comps, /dcf, /earnings, /one-pager, /ic-memo, /source
4. Send the results to the deal team.
```

**Line 1 needs the full path.** Select the Cowork tab in the Desktop app's mode selector, then "Customize" on the left sidebar, then "Browse plugins". From there select "Personal", click "+", choose "Add marketplace from GitHub", and enter `https://github.com/anthropics/financial-services`.

**Line 2 skips the core and gives no reason to install the add-on.** The financial analysis plugin goes in first. Then explain that investment banking drafts confidential information memorandums (CIMs), teasers, and process letters, builds buyer lists, runs merger models, and creates strip profiles.

**Line 3 omits arguments and purposes.** These commands are Skills from across the plugin set. Replace the line with this table:

| Skill | Result |
| - | - |
| `/comps [company]` | Comparable company analysis |
| `/dcf [company]` | Discounted cash flow (DCF) valuation model |
| `/earnings [company] [quarter]` | Post-earnings update report |
| `/one-pager [company]` | One-page company profile |
| `/ic-memo [project name]` | Draft investment committee memo |
| `/source [criteria]` | Deals sourced on the given criteria |

**Line 4 leaves out the review step.** State that a qualified professional should always review AI-generated financial analysis before it is used in decision-making.